# Troubleshooting: `GET /v1/environments` on the Claude API

These entries cover List Environments, a beta method of the Claude API.

**An environment that was archived is not in the list.**
Archived environments are left out unless the request asks for them, because the boolean query parameter `include_archived` defaults to false. Set it to true:

```bash
curl "https://api.anthropic.com/v1/environments?include_archived=true" \
    -H 'anthropic-version: 2026-10-21' \
    -H 'anthropic-beta: managed-agents-2026-04-01' \
    -H "Authorization: Bearer $ANTHROPIC_API_KEY"
```

**Only 20 environments come back.**
Twenty is the default of `limit`, the query parameter that sets the most environments one response returns. Any value from 1 to 1000 is allowed, so `limit=1000` gives the largest batch. Raising it does not replace paging, so also look at `next_page` in the response.

**It is unclear whether the list is complete.**
Check `next_page`. A `null` value means nothing is left to fetch. A string value is a cursor: repeat the request with that string as the `page` query parameter, and continue until `null` appears. The cursor is opaque, so it has to come from the previous response and should not be replaced with a page number such as 2.

**The call returns HTTP 400.**
Read `error.details.error_code` in the response body. List Environments has two specific codes, and both use status 400:

- `claude_code_key_creator_not_member`
- `organization_on_hold`

Since the status is the same for both, only the code tells them apart. The method can also return the general HTTP errors that apply to any Claude API method, so a failure will not always carry one of these two codes.